# Reply to a colleague: "I set a thinking budget and the response shows no reasoning"

Hi Dana,

Your call is correct. This is what you sent to Claude Sonnet 4.6 with the OpenAI Python SDK, through Anthropic's OpenAI SDK compatibility layer:

```python
response = client.chat.completions.create(
    model="claude-sonnet-4-6",
    messages=[{"role": "user", "content": "Check this proof for gaps."}],
    extra_body={"thinking": {"type": "enabled", "budget_tokens": 2000}},
)
```

`extra_body` is the right place for it. OpenAI's SDK has no argument called `thinking`, so the object goes in as an additional request body field, and that turns thinking on for this model.

You see no reasoning because the layer does not put Claude's thinking in its responses. If your proof checker has to display the reasoning, move it to the native Claude API, which can return summarized thinking.

The two workarounds you proposed will not help. Changing the type to `{"type": "adaptive"}` gets a 400 error from the layer, and `reasoning_effort` is ignored. Adaptive thinking does occur here in one case: when a model rejects `enabled` on the native API, the layer converts `enabled` to adaptive. You still have to send `budget_tokens` to such a model, and the number has no effect.

You also asked which rate limits apply. Calls through the layer follow Anthropic's standard limits for the `/v1/messages` endpoint, so those are the figures to plan your test run around.

The layer is intended primarily for testing and comparing models, which is another reason to build the shipped version natively.

Sam